**I'm new to writing Claude Code commands. How does the plugin-dev settings example lay out the questions it passes to AskUserQuestion?**

The example command create-settings-command.md, in the plugin-settings skill of Anthropic's plugin-dev toolkit, passes AskUserQuestion a JSON object with a `questions` array. Each question carries a `question` text, a `header`, a `multiSelect` flag (false means the user picks one choice) and an `options` array. Every option has a `label` and a `description`. Shortened to its first question, the input reads:

```json
{
  "questions": [
    {
      "question": "Enable plugin for this project?",
      "header": "Enable Plugin",
      "multiSelect": false,
      "options": [
        {
          "label": "Yes",
          "description": "Plugin will be active"
        },
        {
          "label": "No",
          "description": "Plugin will be disabled"
        }
      ]
    }
  ]
}
```

The full command adds a second question with the same fields.